Midpage Legal Research is a plugin listed in the Claude marketplace. It connects Claude to four kinds of US legal material: case law, statutes, regulations and agency guidance. The plugin is meant for legal research and litigation work. Anyone who wants to use Midpage Legal Research with Claude needs a Midpage account, which the listing states is required.